**A Claude deprecation announcement: what to do first**

A Claude model deprecation announcement is the point at which Anthropic suggests users begin experimenting with newer models, and it suggests doing so as soon as possible. The goal is to identify the best alternative model prior to retirement, the stage at which users lose access to the old model. Starting right after the announcement lets a user settle on a replacement while the deprecated model has not yet been retired.